# Design note: gating a CI job on `claude plugin validate`

**Goal.** A CI job for a Claude Code plugin should separate a faulty plugin from a validator that couldn't run. The exit code of `claude plugin validate` follows its verdict line, so the job branches on the code.

| Exit | Verdict line | Cause |
| :- | :- | :- |
| `0` | `Validation passed` or `Validation passed with warnings` | The manifest loads; under `--strict`, there were no warnings either |
| `1` | `Validation failed` | An error |
| `1` | `Validation failed (--strict treats warnings as errors)` | A warning under `--strict` |
| `1` | Starts `Validation failed (--profile directory` | A failure in the checks against Anthropic's directory, such as a problem that would get a submission refused |
| `2` | `Unexpected error during validation: <reason>` | The validator itself failed, for example on an unreadable path |

The `--profile directory` flag needs Claude Code v2.1.305 or later.

**Report.** The job adds `--json` (v2.1.259 or later), which keeps the same exit codes and writes one JSON object to stdout:

```bash
claude plugin validate ./my-plugin --strict --json > report.json
status=$?
```

The job reads five top-level fields. `success` repeats the verdict of the exit code, `strict` records whether warnings were treated as errors, and `target` is the resolved path. `manifest` holds the manifest's own result, or `null` when the run had no manifest. `contents` covers files with an error, warning or note, each with its `file` and its `errors`, `warnings` and `notes` arrays.

**Edge cases.** On exit `2`, stdout is empty and the message goes to stderr, so the job skips parsing `report.json`. For a directory holding both a marketplace file and a plugin manifest (both validated from v2.1.289), `manifest` is the marketplace result and the plugin's results are in `contents`.